# AWS profiles and credential files in Claude Desktop on 3P

Two string keys, both available since version 1.2581.0, tell Claude Desktop on 3P (third-party inference) how to use AWS credentials that are stored in files. One says which profile to use, and the other says where the files are. The Bedrock Mantle provider ignores both, since it accepts only a bearer token.

The first is `inferenceBedrockProfile`, which the app labels **AWS profile name**. Its value is the AWS named profile that supplies inference credentials. The second is `inferenceBedrockAwsDir`, the **AWS config directory**, which is the folder that contains the AWS config and credentials files. When no bearer token is set, that folder defaults to `~/.aws`.

The profile name matters on remote machines as well. A Code session over SSH to a Linux or macOS host signs in with the profile of the same name that the host has. If a developer works on three hosts, that developer needs the profile on all three, and a colleague on those hosts needs it too. Claude's `aws` commands on a host run under this profile, and for that reason it should grant inference access and nothing more. One setting changes the order: with `claudeCodeProcessWrapperEnabled` turned on, a host's launcher leads.

The files themselves follow three guidelines. Use regular files instead of links. Give them a folder of their own. Store any `credential_process` program somewhere the user has no write access.